Two admins at a comic-book cataloging site disagree about their AWS organization policy, which refuses outside accounts. One wants to exempt Anthropic's whole account so it can reach their safety-data bucket, and the other wants to permit only specific calls.

For customer-owned storage on Amazon S3 in Enterprise Frontier Safeguards (beta), the narrower exception has to allow `sts:AssumeRole` and `sts:SetSourceIdentity` from roles in Anthropic's AWS account whose names start with `anthropic-storage-broker-` or `anthropic-review-broker-`. That should be enough, but it is unconfirmed: Anthropic has seen **Test setup**, the Claude Console's check of the bucket setup, pass only with the account-wide exception.

A passing result wouldn't fully settle their argument. **Test setup** never tries the `review` role, so success doesn't show that `anthropic-review-broker-` is covered. If they go narrow, they should read the exception to confirm it includes both prefixes.